On Monday a solar installer's quoting agent started sessions without trouble. On Tuesday the developer added a second outside service, a roof-imagery provider, and every attempt to start a session came back with a 400 error.

The agent runs on Claude Managed Agents (beta) in an environment with `limited` networking. In that mode, session creation compares the host of each MCP (Model Context Protocol) server declared on the agent with the environment's `allowed_hosts` list. One declared server whose host is missing from the list is enough to fail the request with a 400.

Two fixes exist, both in the environment's networking configuration. The developer can add the imagery provider's host to `allowed_hosts`. Alternatively, setting `allow_mcp_servers` to `true` switches this check off, so declared MCP server hosts are no longer compared with the list at session creation.